**Project ID present, tag value missing**

"Project ID, no tag value" describes a Usage and Cost Analytics API row for usage in a project that had no value for the tag at the moment the usage occurred. An upgraded project whose tags weren't copied is one example. When a project tag was changed recently and the report still shows the previous value or none, check the report again later. Reports by project and project tag are in beta, with the header `analytics-usage-cost-2026-08-24`.